Who calls a URL determines its hostname when an authorization server's document is edited for a Claude Enterprise MCP tunnel. The MCP server needs to reach `jwks_uri` and any introspection endpoint, so those stay where it can. Browsers need a host they can open for `authorization_endpoint`. Claude gets the route's tunnel hostname, such as `https://auth.abc123.tunnel.anthropic.com`, for `issuer`, `token_endpoint`, `registration_endpoint` and any userinfo or revocation endpoint. `S256` remains in `code_challenge_methods_supported`. Dividing hostnames this way is the split metadata method.